Claude can design and build interactive PDF forms, meaning PDFs that people complete directly inside their PDF reader. The forms it produces can contain text fields, drop-downs, checkboxes and clickable links, and they can span multi-page layouts. Claude takes care of the technical details of building those elements, so the person requesting the form can concentrate on deciding what information needs to be collected.